**I reloaded a saved conversation after a failed request, and a call that died hours ago still shows as running. What did my loop skip?**

It skipped cleanup. With async tools on the Claude Messages API, a slow call first gets a running result and later a final one. Whenever your loop stops, including after a failed request or an error during a wait, cleanup code should do three things:

1. Add to `messages` any final results that the loop never sent.
2. Stop the work behind each call that is still running.
3. End each of those calls with a `failed` result in `messages`.

None of this sends an API request. It only repairs the local history, which matters once you save `messages` and send the conversation again later.